An engineering director has been told by her board to put a new AI coding assistant in every developer's hands by the end of the month. She has no plan yet and wants to explain what haste could cost.

Anthropic's article "How to scale agentic coding across your engineering organization" gives her a contrast to cite. It concerns agentic coding tools, which handle multi-step tasks rather than only completing code. According to the article, teams that deploy agentic coding thoughtfully see meaningful improvements in development velocity and engineer satisfaction. Teams that rush deployment without proper planning encounter resistance, inconsistent results and difficulty demonstrating value. The article says the difference between successful and struggling implementations often comes down to execution. As an alternative to deploying to everyone at once, it recommends building expertise incrementally while maintaining momentum.